Ravi operates the outbound proxy for a fleet of Rust services. A new service that manages the organization's Claude setup is about to ship, and he needs the exact verbs and paths to permit for its target-handling code.

The service uses the Anthropic Rust SDK's beta accessor `client.beta().organization().claude_tag().bundles().targets()`, which manages the targets of a Claude Tag bundle across two paths.

On `/v1/organizations/claude_tag/bundles/{bundle_id}/targets`:

- `create(TargetCreateParams)` is a `POST` returning `BetaClaudeTagBundleTarget`.
- `list(TargetListParams)` is a `GET` returning `Page<BetaClaudeTagBundleTarget>`.

On `/v1/organizations/claude_tag/bundles/{bundle_id}/targets/{target_id}`:

- `retrieve(TargetRetrieveParams)` is a `GET` returning `BetaClaudeTagBundleTarget`.
- `delete(TargetDeleteParams)` is a `DELETE` returning `BetaClaudeTagDeletedBundleTarget`.

Ravi's rules need `POST` and `GET` on the collection path, plus `GET` and `DELETE` on the single-target path. None of the four methods sends a `POST` to the `{target_id}` path.